**Opting out of the Development Partner Program on prepaid billing**

The Development Partner Program, Anthropic's optional program for sharing Claude Code sessions, can be left from Claude Console on a prepaid billing account. An admin who is authorized by the organization to enter into agreements follows these steps:

1. In Claude Console, go to Settings > Privacy controls.
2. Locate the Development Partner Program section.
3. Click "Leave."

Data shared before opting out is still retained for up to two years.